Tomás, a backend developer on Ubuntu, likes all of his software to be upgraded together with the rest of the system. He wants Claude on his desktop without tracking new versions by hand.

The highly recommended way to install Claude Desktop on Linux (beta) is from Anthropic's apt repository, because updates then arrive through normal package updates rather than in-app. It applies to Ubuntu 22.04 LTS+ and Debian 12 (bookworm)+, on x64 or arm64. In a terminal, Tomás downloads the signing key, adds the repository, and installs the package:

```
sudo curl -fsSLo /usr/share/keyrings/claude-desktop-archive-keyring.asc https://downloads.claude.ai/claude-desktop/key.asc
echo "deb [signed-by=/usr/share/keyrings/claude-desktop-archive-keyring.asc] https://downloads.claude.ai/claude-desktop/apt/stable stable main" | sudo tee /etc/apt/sources.list.d/claude-desktop.list
sudo apt update && sudo apt install claude-desktop
```

Afterward he launches Claude from the applications menu, or runs `claude-desktop` from a terminal, and signs in.